# Worked example: reading a Google Cloud token exchange that began in Slack

A Claude Code session that originated in Slack makes a request that needs Google Cloud credentials. The Claude Code agent proxy, which injects credentials into a session's requests, mints an identity token and exchanges it. `GET /v1/compliance/activities` returns an event like this excerpt:

```json
{
  "type": "ccr_agent_proxy_anthropic_oidc_token_exchanged",
  "agent_id": "cagt_01HX...",
  "credential_id": "apc_01HX...",
  "profile_id": "capp_01HX...",
  "session_id": "cse_01HX...",
  "target": "gcp",
  "service_account": "example@example-project.iam.gserviceaccount.com",
  "slack_threads": [
    {
      "channel_id": "C0123ABCDE",
      "enterprise_id": "",
      "team_id": "T0123ABCDE",
      "thread_ts": "1714000000.123456"
    }
  ]
}
```

The event exists because "gcp" is an exchange target: the token became short-lived credentials in the organization's own cloud. A "direct" credential skips the exchange and would have no such event.

`agent_id` is filled, so an agent owns the session; it would be empty otherwise. `credential_id` and `profile_id` name the credential row and its agent proxy profile. `session_id` could equally read "session_01HX...", since it takes whichever form the session's credential presented.

`service_account` shows the account the federated token was exchanged into. Direct use of the federated token, or a target other than "gcp", would leave it empty.

`slack_threads` lists up to 64 threads in the session's provenance. The blank `enterprise_id` means the workspace is outside an Enterprise Grid. `thread_ts` would be blank if no thread were recorded, as for a session bound to a whole channel or one that began before its thread existed.

On the related `ccr_agent_proxy_anthropic_oidc_token_minted` activity, `audience` for "gcp" is the credential row's Google workload identity pool provider URL, and `token_expires_at` is the token's expiry. An "aws" credential would show the fixed token-exchange audience, and a "direct" one the row's configured audience.